**Briefing for enterprise buyers: what a Claude certification signals**

Anthropic's Claude Certification Program offers two kinds of evidence to a company choosing a consulting or engineering partner: one about individuals and one about firms.

**Individuals.** Anthropic's position is that a certification shows validated capability, not attendance at a course. All exams are proctored, meaning supervised, and identity-verified. Subject matter experts designed them, Anthropic's own Applied AI team among them, so that they reflect real field work. Each credential corresponds to a role, which tells a buyer what the holder was tested on.

**Firms.** A firm's tier in the Claude Partner Network draws on three measures: certified practitioners, deployed customers and public customer references. Global Premier, the top tier, requires:

- 1,000 certified practitioners
- 100 customers across three regions
- 15 public customer endorsements

In its July 23, 2026 announcement, Anthropic scheduled the next review of these criteria across the network for October 1.

**Why the exam controls exist.** According to Anthropic, supervision and identity checks matter because decisions rest on these credentials. Counts of certified practitioners determine where a firm stands in the network, and they are relevant when companies vet who will work on their systems.

**Pearson's view.** Vishaal Gupta, President of Enterprise Learning and Skills at Pearson, said in the same announcement: "Anthropic has built the first proctored certification among AI labs that uses the same trusted infrastructure for skills, credentials, and verified outcomes that Pearson uses across professional licensure." Pearson is the company Anthropic works with to deliver the program.